**What a view is in MCP Apps**

In MCP Apps, a view is one rendered instance of an app's UI in Claude. When a shopping list MCP App appears in a conversation, that rendered list is a view. The view's script is where a developer registers app tools, which are the tools that give Claude an action in the app, such as `add_item` for adding an entry to the list. Not every organization or conversation has app tools.